An analyst on a logistics team built a Python research agent with the Claude Agent SDK and starts it by hand in a terminal whenever a coworker asks. He has one spare virtual machine, one team to serve, and he still changes the code daily.

Docker fits his case. In the Claude Cookbook guide "Hosting your agent" (May 22, 2026), Docker is tier 1 of three. It runs on your own machine or a single VM and suits the dev loop, internal tools and single-tenant use. A container here packages the running agent process with its filesystem. The trade-off is manual work: at this tier he starts containers, routes requests, restarts crashes and persists conversations by hand. The guide builds its image from the `claude_agent_sdk/` directory:

```bash
docker build -f hosting/Dockerfile -t research-agent .
```

The same image moves unchanged to the Modal and Kubernetes tiers.